One published date usually covers a Claude model on several platforms, and any exception among them is listed by platform name on Anthropic's model deprecations page. Claude Opus 4.5 shows the pattern: the listed retirement is January 22, 2027, while Microsoft Foundry is named with February 22, 2027 for Azure subscriptions that sent requests to it before January 22, 2027. The platforms treated this way are Microsoft Foundry, the Claude API, Claude Models on Google Cloud (Anthropic managed) and Claude Platform on AWS, together called the Anthropic-operated platforms.